The Zoom plugin for Claude, a partner-built plugin in Anthropic's knowledge-work-plugins repository, includes a WebSockets troubleshooting guide that answers the question "Where Is the WebSocket URL?" The symptom it describes is a developer who can't find a generic `wss://...` endpoint that works for everyone. According to the guide, the reason is that a Zoom WebSockets connection is parameterized by two things: the developer's subscription, identified by `subscriptionId`, and an access token.